Exactly two cross-file errors appeared when five Python files were ported to TypeScript under an amended rulebook, and a single referee round cleared both. One was a type alias defined twice; the other was a callback signature tighter than the original's duck typing allowed. They were found by tsc running inside the translation loop, with Step 4 folded into Step 3. This was the Steps 3–4 outcome for toml 0.10.2 in Run 1 of the Claude Code Migration Kit.